After requesting a copy of their organization's data in Claude, a Primary Owner on a Team or Enterprise plan should watch the inbox of the email address tied to their account. There may be a short wait while the file is generated. Once processing finishes, an email arrives there with the download link for the organization data export.